Controlling how Claude behaves, using CLAUDE.md and Hooks, is one skill on offer; another is creating a setup that persists and is aware of the project, assembled from CLAUDE.md, smart prompting and structured workflows. CLAUDE.md is the element common to both goals. Developers can learn each of them in the Claude Code webinar series that Anthropic runs.